`document` blocks, the content blocks that carry source documents for Claude API citations, do not accept every file format. Two examples of unsupported types are .docx and .xlsx, and those are illustrations, not a complete list. A file of an unsupported type needs converting to plain text, after which the resulting text is included directly in the message content.